**Keeping a session going after you close Claude Desktop**

Suppose you want to hand Claude Code a task and quit the desktop app while the work carries on. A session can continue with the app closed if it was started in the Cloud environment of the Code tab in Claude Desktop. By default, Anthropic manages the infrastructure these sessions run on. Choose Cloud in the environment selector when you begin the session.